**Can I use file paths like `reports/2024 q1.txt` as the IDs for requests in a Claude Message Batch?**

Not as written, because the slash, space and period aren't allowed. The `custom_id`, the ID you assign to each request in a Message Batch on the Claude API, has three rules. It has to be unique within that batch, it has to be 1 to 64 characters long, and it may contain only letters, numbers, hyphens and underscores. Something like `reports_2024-q1` passes.

Any ID that meets those rules works. The easiest choice is usually an ID that the item already has. When summarizing support tickets, for example, using the ticket's ID, such as `tkt-20931`, means each result points straight back to its ticket.